A library's catalog assistant runs on the library's own server. After the developer supplied her own list containing only a shelf lookup function, the agent's shell commands stopped getting any answer.

Her list replaced the default one. In Claude Managed Agents (beta), the self-hosted helper `EnvironmentWorker` manages the session's `AgentToolContext` and the toolset automatically, and it uses the standard agent toolset by default. The `tools` option (Go: `ToolsFunc`) is a factory: a function that receives the session's `AgentToolContext` and returns the tool list. The worker answers only the tools on that list, so it must include every tool that the agent can call.

In Python, she adds the bash tool beside `find_shelf`, her function decorated with `@beta_async_tool`:

```python
from anthropic.lib.environments import EnvironmentWorker
from anthropic.lib.tools.agent_toolset import beta_bash_tool

worker = EnvironmentWorker(
    client,
    environment_id=environment_id,
    environment_key=environment_key,
    tools=lambda env: [beta_bash_tool(env), find_shelf],
)
```